`projectCoordinatorEnabled` is a boolean managed-configuration key in Claude Desktop on 3P, labeled "Project coordinator" and available since version 18.57950.1. It lets Claude coordinate the organization's projects, working across threads, files, and repositories. The key `projectsEnabled`, which allows projects, must be on too. With `autoModeEnabled`, project chats and their threads normally run in Auto mode, unless a user picks another mode.